**Once my JWT's signature verifies, Anthropic should accept it for Workload Identity Federation, right?**

A good signature isn't enough. Two further checks can deny the exchange with `401 authentication_error`. One is expiry: a JWT whose `exp` is in the past by more than the 30-second skew window is refused. Confirm that your identity provider projects a fresh token and that the Anthropic SDK is rereading the token file. The other is the federation rule's `match` block, which a verified JWT's claims must satisfy. Decode the token and compare each claim with the rule. `subject_prefix` is case-sensitive, and `audience` requires an exact element match in the `aud` claim.